**Q: What's the best way to get Claude to turn a deck into text? Do I need to loop over the slides one by one?**

The Claude Cookbook recommends having Claude narrate the deck sequentially from start to finish. Its recipe on charts, graphs and slide decks describes this as passing Claude the current slide together with its prior narration.

The recipe's Python sample does not loop over slides, though. It sends the entire PDF as one `document` block, adds a single narration prompt as a `text` block, and ends that prompt with "Show the full response in a single message." One call to `claude-sonnet-5-5` covers the 27-page example deck, using streaming and `max_tokens=32000` because the output is long.